## `Telemetry collector that also gets your token`

`Telemetry collector that also gets your token` is a row on the Claude Code sign-in screen that shows the developer the host of the organization's OpenTelemetry collector. It relates to in-app Workforce Identity or Entra ID sign-in when **Collector authentication** in the Enterprise Admin Console is **Reuse the inference credential**. In that setup, Claude Code 2.1.345 and later sends the collector the developer's access token, which isn't limited to Claude. The Google Cloud token gives access to everything the developer can reach in Google Cloud, and the Microsoft token gives access to the Azure AI services the developer can reach.